**Worked Example: Preparing a User Conference with Blackthorn Forge MCP**

Blackthorn Forge MCP is an MCP server that lets Claude operate Blackthorn Events in Salesforce. Its intended users are planners, marketers and ops teams running events on Blackthorn's Salesforce-native package. This example follows a planner through three requests that Blackthorn offers as typical.

**Step 1: reuse an earlier event.** The planner writes, "Clone last year's user conference into a new event for October." Cloning shows a dry-run preview first, and Blackthorn says that an event can be cloned in seconds. No record ID has to be supplied, because, according to Blackthorn, the server resolves event names to Salesforce IDs itself and never asks for a raw one. Tools in the same group can then create or update the event, its ticket types and its sessions.

**Step 2: adjust registration.** Next comes "Add a dietary-restrictions question to the registration form." Adding questions is one of the form tools' three jobs. The other two are building registration forms and creating managed dropdowns.

**Step 3: follow up by email.** Later the planner asks, "Schedule the reminder email for everyone who hasn't checked in yet." The email and audience tools schedule campaigns, and they can also browse templates, list segments or audiences, and pull performance metrics.

Each step writes to Salesforce, and Blackthorn says that every write is guarded. Had the planner asked to delete something along the way, the delete would have required an explicit confirm flag. Blackthorn adds that internal field names are never echoed into the chat.